**Q: What format do the holdings take when /pre-meeting sends a portfolio to the analytics platform?**

The /pre-meeting skill of Claude for Financial Advisors tells Claude to build the payload, the data sent to create the saved portfolio, as the platform's own tool documents it. The skill spells out three points. Positions are identified by their 9-character CUSIP. Weights are given as fractions that sum to 1.0 against a per-account value. Within an account, the payload carries weights or market values, but never both. The platform in question is the portfolio analytics platform, for example BlackRock Advisor Center, and the CUSIPs come from resolving each position through its security search beforehand.